After a gym chain merged its class scheduling and retail systems, its member assistant on `claude-sonnet-5-5` went from 25 functions to 80. Members now report that asking to freeze a membership sometimes triggers the class cancellation function. The developer has rewritten the prompt twice.

The size of the function list is worth checking first. Claude's ability to pick the right tool degrades once more than 30–50 tools are available, and 80 is beyond that range. The tool search tool on Claude Platform addresses this by loading a focused set of relevant tools on demand, which keeps selection accuracy high even across thousands of tools.

`claude-sonnet-5-5` supports it. The developer adds `tool_search_tool_regex_20251119` or `tool_search_tool_bm25_20251119` to the `tools` list, leaves that entry non-deferred, and marks the functions that shouldn't load up front with `defer_loading: true`.